**Q: The API says `read_only: false` for a Claude Tag domain entry, but the same entry is tagged "Read-only" in claude.ai. Is something out of sync?**

Nothing is out of sync, because the two describe different things. The **Read-only** label in claude.ai is about the methods that the domain entry allows. The `read_only` field is about whether the Claude Tag API can modify the entry: when it's `true`, updates and deletes return `400` with `domain_read_only`.

An entry can carry the label and still have `read_only` set to `false`, as yours does. The field is also unrelated to Claude Tag read-only mode, despite the similar name. To decide whether a script may edit an entry, rely on the field. The Claude Tag API is a beta for Claude Enterprise organizations only.